Writing his own storage backend for agent transcripts, Devon adds a test that serializes each entry before saving, serializes it again after loading, and compares the two strings. Against Postgres the test fails, although every field and value is present.

His test is stricter than the Claude Agent SDK for Python demands. The `SessionStore` contract, which every transcript store implements, requires `load()` to return entries that are deep-equal to what was stored, meaning the same structure and values. Byte-equal output is not required, and the SDK never byte-compares stored entries. Key reordering by Postgres `jsonb` is therefore explicitly allowed. Devon can check his adapter with the shipped conformance harness, which proves correctness but not resilience under load:

```python
import pytest
from claude_agent_sdk.testing import run_session_store_conformance

@pytest.mark.anyio
async def test_my_store_conformance():
    await run_session_store_conformance(lambda: MyStore(...))
```